`./scripts/detekt-baseline` is a script in the anthropics/anthropic-sdk-java repository that regenerates the detekt baseline files, `config/detekt/baseline-*.xml`. A baseline records pre-existing violations of the detekt lint rules that are to be fixed later. The script should be run after editing rule code in `anthropic-java-detekt-rules`, the module of custom rules for the Java SDK house style, so that the violations are regenerated.

```bash
./scripts/detekt-baseline   # regenerate config/detekt/baseline-*.xml
```